The founder of a small fitness startup, Amara, needs a sign-up page and has no designer to tell her which visual style to pursue. She wonders whether she has to settle the look herself before asking Claude for anything, and whether she will receive working code.

The README of Anthropic's Frontend Design plugin, found in the `claude-plugins-official` repository, describes what follows a frontend request: "Claude will choose a clear aesthetic direction and implement production code with meticulous attention to detail." That statement has two parts. Claude picks the aesthetic direction, meaning the overall visual style of the interface, and it then writes production code that carries the style out. The README makes this claim right after short sample prompts such as "Build a landing page for an AI security startup", so by its account a one-line request from Amara leads to both the style choice and the code.